**Include your connectors**

**Include your connectors** is an option that the Claude Console's dialog box might display when you publish an OAuth app for review in the Sign in with Claude beta. Before you submit, select up to 10 connectors whose servers use this app's client ID. The Console submits them right after the app. Anthropic can then turn on the **Continue with Claude** dialog box, which offers sign-up to people who add your connector, as soon as it approves the app.